The owner of a print shop asks her nephew, who set up some automation for her, a blunt question: if one of the free components misbehaves and she loses a day's files or sales, who pays? He checks the component in question, Pillow 11.3.0, in the `THIRD_PARTY_NOTICES.md` file of Anthropic's anthropics/skills repository on GitHub.

Pillow appears there under the MIT-CMU License (HPND), whose text says that Secret Labs AB and the author disclaim all warranties for the software, including all implied warranties of merchantability and fitness. It also states that they are not liable for special, indirect or consequential damages, or for any damages resulting from loss of use, data or profits. That exclusion covers actions of contract, negligence or other tortious action arising from the software's use or performance. By the license's own terms, he tells her, those authors accept no liability for such losses.